**Q: What counts as a "local execution" setting in the Claude Desktop deployment configuration activity?**

In the Compliance API's `claude_desktop_deployment_configuration_updated` activity, `local_execution_settings_changed` covers settings that name something on members' machines: a credential helper program; a local MCP server's command, arguments or environment helper; a headers helper; a cloud SDK directory, file, CLI or named profile.

It also covers settings deciding what may run there without asking or where it may connect: a managed server's tool permissions and sign-in mode, the local-server and always-allow switches, extension loading and signing, auto mode, the disabled built-in tools, and the workspace egress allowlist. Group assignments of managed servers and group priority order are reported there as well. Entries are setting paths, never values.